**Q: Which hostname and path do I call for Claude Platform on AWS? I keep mixing it up with the Bedrock URLs.**

Claude Platform on AWS serves the Claude API, with paths of the form `/v1/{endpoint}`, at `aws-external-anthropic.{region}.api.aws`. Amazon Bedrock has two endpoints of its own, each with a different host and API surface:

| Offering | Base URL | API surface |
| --- | --- | --- |
| Claude Platform on AWS | `aws-external-anthropic.{region}.api.aws` | Claude API (`/v1/{endpoint}`) |
| Bedrock `bedrock-mantle` | `bedrock-mantle.{region}.api.aws` | Messages API at `/anthropic/v1/messages` |
| Bedrock `bedrock-runtime` | `bedrock-runtime.{region}.amazonaws.com` | Bedrock Converse / InvokeModel |

Watch the domain suffix: only `bedrock-runtime` uses `amazonaws.com`, while the other two end in `api.aws`.